Flat-pack furniture comes as assemblies made of smaller assemblies, and a manual-digitizing tool needs to capture that. Its developer described a part as something whose sub-parts have the same shape as the whole record. The API took the request, but sub-parts come back empty.

The tool uses structured outputs on Claude Platform, with Claude Opus 5.5 and this schema:

```json
{
  "type": "object",
  "properties": {
    "part": { "type": "string" },
    "subparts": { "type": "array", "items": { "$ref": "#" } }
  },
  "required": ["part", "subparts"],
  "additionalProperties": false
}
```

`"$ref": "#"` is a reference to the root schema. On Claude 5.5 and earlier models, the API accepts it outside `$defs` and `definitions`, but Claude can't nest a value there. The output has an empty or invalid value, and no error is returned. Acceptance of the schema proves nothing in this case, so the developer should remove the root reference from that position.